# Worked Example: Building an MCP Core Maintainer Agenda

A release manager for the Model Context Protocol is preparing a regular Core Maintainer meeting under SEP-3398 (accepted 2026-10-14). Formal reviews take place at these meetings during the review window, and the agenda with proposal links is due two weeks beforehand. The manager works from the public SEP review queue at voting.modelcontextprotocol.io/p/seps, where each entry lists the proposal link, sponsoring group and representative, named maintainer sponsor when assigned, review type, readiness date, roadmap alignment, and target review cycle.

Suppose the queue holds five hypothetical proposals, with all formal reviews ready:

| Proposal | Type | Roadmap-aligned | Readiness date |
| - | - | - | - |
| A | Formal | No | April 2 |
| B | Formal | Yes | May 1 |
| C | Pre-review | Yes | March 20 |
| D | Formal | Yes | April 15 |
| E | Pre-review | No | April 1 |

Ready formal reviews outrank pre-reviews, so C waits behind A, B, and D despite having the oldest date. Among the formal reviews, roadmap alignment lifts B and D above A, and the older date puts D before B. The order is D, B, A, C, E. Any exception to it needs a reason recorded in the queue.

Assume only D and B fit. A was deferred purely for lack of agenda time, so it keeps April 2. If B is returned for substantive revision, it loses May 1 and receives a new readiness date on resubmission. None of the five was guaranteed review time or release inclusion by being queued.

For D and B, reviewers comment asynchronously in the preceding week while authors and sponsors respond. The author, Working Group lead, or designated Core Maintainer then presents, a recorded vote follows, and the outcome and follow-up appear on the SEP PR and in the queue.